**Before you deploy MCP tunnel release 3.0.0 in Claude Enterprise with Helm**

These checks come ahead of a Kubernetes install of the MCP tunnel stack for Claude Enterprise.

1. **Look for an existing research preview tunnel.** Open the tunnel's page in claude.ai. A **Beta** badge, the label **Beta token**, or the absence of a **Connect tokens** section marks a research preview tunnel. If you have one, read the "Upgrading from research preview" migration guidance before doing anything else.

2. **Know what the release contains.** Release 3.0.0 has three components. The Helm chart is named `tunnel` and has version `3.0.0`. The proxy image is `tunnel-gateway` at `v1.0.0`, and the tunnel client image is `tunnel-client` at `v0.4.9`.

3. **Verify the release.** Verification belongs before deployment, and it is the same step whether you use Helm or Docker Compose. For reference, the published digest of the `tunnel` chart at `3.0.0` is:

   ```
   sha256:0a37c8cdadc366611c92db24d0c13bb616484d036acf7454b1d275fe9d92aa17
   ```

4. **Check your node architecture.** Both images in 3.0.0 are provided for `linux/amd64` and `linux/arm64`, so confirm that the nodes meant to run them use one of these platforms.

After installing with `helm`, confirm which release is in place:

```bash
helm list -n mcp-tunnel
```

The chart version in the output is the name under which the release is listed. For this install it should be `3.0.0`. When you later move the install to a newer release, follow the "Upgrade to a new release" procedure.